A client that has just supplied the input an MCP (Model Context Protocol) task was waiting for does not learn the task's new state from the immediate reply. In SEP-2663's example flow (Tasks Extension, created 2026-04-27, kept as a Final historical record), the server handles the input asynchronously and returns the task to `working`, which shows up when the client polls `tasks/get` afterwards. The immediate reply has the result `{"resultType": "complete"}` and nothing more; it is the acknowledgement of `tasks/update`.